**Could `aud` in a Claude Managed Agents grant list several audiences, or come back in some normalized form?**

Neither. In a workload authorization grant (the JWT that Anthropic sends to your token endpoint for an agent; beta, available by request), `aud` is an array containing only your authorization server's issuer URL, written exactly as it appears in your metadata:

```json
{
  "aud": ["https://auth.example.com"]
}
```

That URL identifies your server. It differs from the customer issuer in `iss`, which is an Anthropic URL identifying the organization that runs the agents. When verifying, check that `aud` is exactly your server's issuer, accepting it either as a string or as the only item in an array.